**Who your personal connectors serve in a Claude Tag channel**

Personal connectors, the tools you set up in your own Claude account, serve only your requests when Claude Tag uses them in a channel. Claude acts under your name in those tools, the same as it does in a direct message (DM), and that includes making changes. No one else in the thread can direct that work.